**How the `email` and `profile` scopes shape a Claude ID token**

`email` and `profile` are scopes that an app puts in its authorization request for signing in with Claude, a Beta Service, and they decide which personal claims the ID token can hold. The `email` scope is needed for two claims: `email`, the address on the Claude account, and `email_verified`. The `profile` scope is needed for `name`, the account's full name, which is still omitted when the account has no name.